**Q: I'd love for Claude to handle a recurring job while I sleep, but I shut my laptop every night. Do I have to leave it on with the app running?**

No. Scheduled tasks in Claude Cowork run in the cloud, so your computer doesn't have to be awake and the desktop app doesn't have to be open. You can set up tasks that Claude runs automatically or on demand. To schedule one, type this in any Cowork task:

```
/schedule
```

Clicking "Scheduled" in the left sidebar also lets you view, create, and manage them. One caveat applies across Cowork: reaching local files, your browser, or your computer requires the Claude Desktop app to be open and connected. Cowork needs a paid plan (Pro, Max, Ultra, Team, or Enterprise).